**Sorting support tickets into JSON with a fixed shape**

A help desk wants every ticket summary from Claude to come back as JSON with the same fields, validated against a schema that the team wrote. The category field should take only a few set values, which an `enum` in the schema provides, with an exception for capitalization on Claude 5.5 and earlier models. On Claude Platform, the feature that guarantees schema-validated JSON output is structured outputs. It is also the alternative to a prefill (a closing `assistant` message that Claude continues) when the goal is JSON that follows a schema.